The enterprise-search plugin's `search-strategy` skill (GitHub repository anthropics/knowledge-work-plugins) demonstrates query broadening, its technique for when initial queries return too few results, with a sample progression:

```
Original: "PostgreSQL migration Q2 timeline decision"
Broader:  "PostgreSQL migration"
Broader:  "database migration"
Broadest: "migration"
```

The first widening drops "Q2 timeline decision", the second replaces "PostgreSQL" with "database", and the last leaves a single word.